**`vN/progress.txt`**

`vN/progress.txt` mirrors the progress line printed by the eval scaffold's runner in `/claude-api hillclimb`, the loop for improving Claude-powered apps. `vN` is the current round's directory. The runner prints the line every 30 seconds in this form:

```
k/N done ... ~Ns left
```

It gives a completed count out of the total and an estimate of the seconds remaining. Questions about how a background run is going are answered from it in one line.